**Our org has zero data retention with Anthropic. Does enabling `strict: true` on tools break that?**

Strict tool use is eligible for zero data retention (ZDR), but the eligibility is qualified rather than unconditional. Your prompts and Claude's outputs are not stored. The one thing that is cached is the JSON schema, for up to 24 hours since it was last used. That caching comes from the grammar pipeline that strict tools share with structured outputs.

A second qualification concerns which model you call: restrictions apply to Covered Models. Before relying on ZDR for an agent with strict tools, confirm whether your model is one of the Covered Models, and account for the fact that your tool schemas are temporarily cached even though message content is not stored.